Letting the system choose where a Claude prompt's cached prefix ends works on the Claude API, Microsoft Foundry, Claude Platform on AWS and the other platforms, with one exception. The developer supplies `cache_control` once, at the top level of the request body, and the breakpoint lands on the last cacheable block. That behavior is called automatic caching. The exception is Amazon Bedrock (`bedrock-runtime`), which answers a top-level `cache_control` with a 400 error. Prompt caching on that platform is enabled by marking content blocks with explicit cache breakpoints.